After approving his test command for good, a mobile developer named Anselm searches his Claude Code settings for an entry ending in a colon and an asterisk, the style his handwritten rules use. The search finds nothing new, and he wonders whether the approval was saved.

He is searching for the wrong spelling. When someone selects "Yes, and don't ask again" for a command prefix, the Claude Code permission dialog writes the space-separated form, such as `Bash(ls *)`, and not `Bash(ls:*)`. Both forms match the same commands, so his file can hold a mix.

A Bash approval of this kind is saved to `.claude/settings.local.json` at the root of the git repository. In some cases, such as outside a git repository or on Windows, Claude Code doesn't use the repository root.